**Q: I'm new to administering Claude Code, and people keep saying "baseline" and "locked" about our central settings. What's the difference?**

Both terms come from Anthropic's "The enterprise guide to securing coding agents" (November 23, 2026), which describes two central configurations for Claude Code beyond the defaults. A baseline configuration sets alternative defaults, or a starting point that individual developers can add to. A locked configuration fixes a set of rules that can't be changed at the developer level. In the guide's words, "Locking a setting is what turns a written policy into an enforced security control."

Where an admin makes the change depends on the type of session. Local sessions are configured in managed settings, while cloud sessions are configured in claude.ai admin settings.